An engineer on a coding agent built with Claude Fable 5.1 suspects that rewriting the opening task message costs the agent its reasoning, and wants to know how the loss shows up in a response.

Claude Fable 5.1 has preserved thinking, which binds each `thinking` block to the conversation before it. The default `--self-test` of the probe script `drop_block_probe.py` reproduces this case. Sending the `thinking-binding-controls-2026-08-01` beta, it replays a thinking block after editing the first user message. The response should hold exactly one `input_transformations` entry of the form `{"type": "thinking_dropped", ...}`, carrying `reason: "prefix_binding_mismatch"`.

On the Claude API there is a second signal. The diagnosis header names the shape of the edit as `pattern=first_message_rewritten`, which tells the engineer that the first message is what changed.